**Q: I do security research and built an MCP server that includes malware purely as a teaching demo. If I label it clearly, can it stay in the MCP Registry?**

No. The official Model Context Protocol (MCP) Registry removes servers that contain malware regardless of intentions. An educational or research purpose does not create an exception, because the rule looks at whether malware is present and ignores why it is there. This differs from how the registry treats security flaws: a server that merely has security vulnerabilities is not removed. The rule applies to the official registry at `registry.modelcontextprotocol.io`, and subregistries may set their own moderation policies.